**I'm new to Claude Managed Agents. What are the basic pieces I have to set up?**

Claude Managed Agents, Anthropic's suite of APIs for building and deploying production agents, is built around three primary resources: agents, environments, and sessions.

An agent is a configuration. It consists of a model, a prompt, a set of tools, and the guardrails around them. An environment is the execution context in which that agent runs, meaning the sandbox container, its networking rules, and the packages pre-installed in it. You can host an environment on Anthropic's cloud or on infrastructure that you control. The third resource, the session, is a single run that pairs an agent with an environment.